Grouped by family, the Opus models are `claude-opus-5-6`, `claude-opus-5-5`, `claude-opus-5`, `claude-opus-4-8`, `claude-opus-4-7`, `claude-opus-4-6` and `claude-opus-4-5-20251101`. Sonnet has `claude-sonnet-5-6`, `claude-sonnet-5-5`, `claude-sonnet-5` and `claude-sonnet-4-6`, while Haiku has `claude-haiku-5-5` and `claude-haiku-4-5-20251001`. Fable contributes `claude-fable-5-2`, `claude-fable-5-1` and `claude-fable-5`, and Mythos contributes `claude-mythos-5-2`, `claude-mythos-5-1`, `claude-mythos-5` and `claude-mythos-preview`. These IDs make up the supported-model list for the Claude Messages API tool loop with thinking.